Plugins for legal data are one of the offerings on Anthropic's Claude for legal teams page (claude.com/solutions/legal). According to Anthropic, they bring three kinds of material into Claude: contract systems, document repositories, and matter data. The connection runs through the Model Context Protocol, abbreviated MCP, which Anthropic describes as open. Legal plugins in general combine tools, skills, and integrations to tune Claude to an industry.